**503 on activate, no error code. Did my bucket fail verification?**

A failed check comes back as a 400 with `storage_verification_failed`, so this is something else. For customer-owned storage on Google Cloud Storage in Enterprise Frontier Safeguards (beta), a 503 with no `error.details.error_code` means that Anthropic couldn't run its check at all. Two Admin API requests can return it: the one that activates an External Storage, which is Anthropic's record of your bucket, and the one that attaches the bucket to a workspace.

Give it a few minutes and send the same request again. If the 503 continues, contact your Anthropic account team.